**Q: Our internal guide says to open the Directory dialog to find plugins and to use the System page in Settings. I can't find either in Claude Desktop now. Is my install broken?**

Your install is probably fine, and the guide needs an update. For third-party deployments, where Claude Desktop is deployed with a third-party provider, v18.35363.2 (2026-12-04) changed Settings to the layout used on claude.ai. Pages were regrouped and some were renamed. System, for example, became Desktop app.

Plugin browsing moved in the same release: open Customize > Plugins > Discover instead of the Directory dialog. System was only one example of a renamed page, so compare the other page names in your guide with what the app shows.